Mei, a paralegal, uploaded two outside skills to Claude on the same morning. The first installed with no message at all. The second appeared with a caution banner. She can't tell whether the first was checked or whether the second is off limits.

Her firm's Enterprise plan has skill and plugin scanning turned on, and she is seeing two of its results. The silent install is what a pass looks like: nothing concerning was found, so the skill installs normally without an extra message. The banner signals a warn result. Claude couldn't fully verify that skill, and it may carry risk depending on where it came from. It remains usable once Mei acknowledges the banner. She should review it carefully first and use it only if she trusts whoever supplied it.